**Pull request description: ask Claude for a status line after a run of silent tool calls**

*Why.* During long chains of tool calls our Claude API agent can print nothing while someone sits waiting. This change counts the steps with no visible output and, once several have passed in a row, asks Claude to report. Holding the request back until then means it is sent only when it is needed.

*What changes in the request.* Our Python call to `client.beta.messages.create` now passes two betas:

```python
betas=[
    "thinking-display-updates-2026-08-18",
    "mid-conversation-system-clear-at-2026-08-21",
],
```

The first is for progress updates. The second permits turn-scoped system messages, which are entries in `messages` with `"role": "system"` and `"clear_at": "next_user_message"`. Claude follows such an instruction until the next user message.

*What changes in the loop.* Each step appends up to three entries, in this order:

1. the assistant message, carrying all of `response.content`;
2. a user message holding the `tool_result` blocks;
3. the system reminder, if one is due.

If `response.stop_reason != "tool_use"`, the loop exits with only the first entry added.

*Note for reviewers.* There is deliberately no cleanup code. Old reminders remain in `messages`, which lets the prompt cache go on matching and keeps subsequent thinking blocks valid.

*Deployment.* Progress updates are in beta on the Claude API, Amazon Bedrock, Claude Platform on AWS, Microsoft Foundry, and both the Anthropic managed and Google managed versions of Claude Models on Google Cloud. Our bedrock-runtime deployment on Amazon Bedrock needs its own small change, since there `thinking-display-updates-2026-08-18` goes in the `anthropic_beta` array of the request body.